**Q: Our department has its own subject line format and signature block for emails to outside firms. Where does oc-status pull those from, and what if there's no subject convention?**

The oc-status skill in the litigation-legal plugin (anthropics/claude-for-legal) reads them from the plugin's `CLAUDE.md`. The subject follows the house convention in the outside counsel directive style, and the fallback is:

```
[Matter: [matter name]] — Weekly status update
```

The signoff, made up of name, role and contact, comes from the `CLAUDE.md` signer default for outside counsel directives. That file also sets the cadence for the email's budget item, which is monthly, quarterly or on-request according to the budget posture recorded there.